**IAM instead of an environment key, and no memory stores**

A developer whose own worker executes tools for Claude Managed Agents might expect to authenticate it with an environment key and to attach a memory store to its sessions. Neither expectation holds in one setup, where IAM handles the worker's authentication and attaching memory stores to sessions is unavailable. That setup is a `self_hosted` environment on Claude Platform on AWS.